**Ticket thread: roll out log verification to two child organizations**

**Description.** We hold a parent-organization Compliance Access Key on Claude Platform. Both children have Access Transparency enabled, so each has its own transparency log, the beta append-only record of its Access Transparency events. We need scheduled verification.

**Priya:** Could a single `axt-verify` process cover both children?

**Marek:** No. With a parent-organization key, it is one copy per child, and each copy has its own `--org` and `--state` file. Here is the draft, which needs Go 1.27 or newer:

```bash
go install github.com/anthropics/axt-verify/cmd/axt-verify@latest

export ANTHROPIC_COMPLIANCE_ACCESS_KEY="<your Compliance Access Key>"
for org in "<child A UUID>" "<child B UUID>"; do
  axt-verify --org "$org" --state "/var/lib/axt-verify/$org.state" run
done
```

The real job must capture each call's exit status separately.

**Priya:** Our secrets tool writes keys to disk. Can we pass the path?

**Marek:** The verifier accepts the key only through `ANTHROPIC_COMPLIANCE_ACCESS_KEY`, never through a flag or a file.

**Priya:** I could fill in the UUIDs from `organization_uuid` on the events.

**Marek:** Those come from the Compliance API responses that we are verifying, so they can't serve as the reference. Use the Claude Console. Switch to the child in the account menu at the bottom of the sidebar and open the Organization page at `platform.claude.com/settings/organization`. The parent's list of organizations in the Console shows the UUIDs too.

**Priya:** And if we end up needing our own implementation?

**Marek:** Then we implement Anthropic's verification checklist ourselves: keys, latest checkpoint, origin, signatures, append-only proof, inclusion proofs, re-checks and saved evidence. It calls for a tlog-tiles library that supports ECDSA note keys.